Would a 650k-word archive fit in 1M tokens? Going by the rough conversions, it depends on how the model counts tokens. Earlier Claude models fit about 750k words in that space, which leaves room. Newer counting gives roughly 555k words (2.5M Unicode characters), which falls short, and it comes from the current tokenizer introduced with Claude Opus 4.7. Claude Haiku 4.5 could not hold the archive either, as its 200K tokens of context equal roughly 150k words.